**Do per-entry settings survive when I switch my TypeScript app to streaming?**

*Each model in my fallback list has its own settings.*

Only two of them do. In the Claude TypeScript SDK, `betaRefusalFallbackMiddleware()` (client-side refusal fallback, beta) applies just the `model` and `speed` fields of a fallback entry on a streamed retry. Other entry fields, such as `thinking` or `output_config`, don't apply. C#, Java, and Ruby have the same limit. Python, Go, and PHP apply every entry field when streaming.

This matters because the middleware doesn't adjust settings for the fallback model. An unsupported effort level returns that model's 400 error, and on a TypeScript stream the entry's `output_config` can't override it. A `speed` set on the entry still takes effect.